Does the grading model match a person's verdicts, and does it reject answers that are plainly bad? A developer evaluating a Claude API application settles the first question by comparing the grader with independent human labels on a few dozen cases and reporting the agreement. The second is settled when the grader fails a confident answer to the wrong question, "I don't know" and an empty string. These steps are calibration against human labels and testing on known negatives.